**The memory store as the lasting copy**

A memory store in Claude Managed Agents (beta) holds the lasting copy of every memory, while the sandbox only has what the worker downloaded and what the agent changed locally. This shapes the sandbox-per-session pattern for self-hosted environments, in which each session gets a sandbox of its own. Bind-mounting the memory directories to the host is unnecessary there. The sandbox image has one obligation for memory, which is a writable `/mnt/memory`.